**What does the Salesforce plugin for Claude do?**

The plugin is named Salesforce in Claude, and it is aimed at sellers. Anthropic lists four things that sellers can do with it:

- research companies
- prep for calls
- review pipeline
- draft CRM (customer relationship management) updates

A seller could, for example, research a company and prepare for a call with it, then draft the CRM update afterward. Anthropic announced the Salesforce in Claude plugin in a post titled "Bringing Salesforce into Claude."